**Pull request description: rework the headline prompt for the spoken news digest**

*Scope.* This change edits the prompt that the digest sends to Claude Opus 5.6 through the Claude API. The headlines are played to listeners by a text-to-speech engine. The techniques used here apply to current Claude models.

*Change 1: the rule now carries its reason.* The old prompt said only `NEVER use ellipses`. The new text reads:

```text
Your response will be read aloud by a text-to-speech engine, so never use ellipses since the text-to-speech engine will not know how to pronounce them.
```

The longer wording is the more effective one. A motivation tells Claude Opus 5.6 what the product is trying to achieve, and the model can generalize from it to produce more targeted responses.

*Change 2: sample headlines added.* Showing examples in the prompt, called few-shot or multishot prompting, is among the most reliable ways to steer format, tone and structure. The prompt now has four, inside the 3–5 range that gives the best results. Well-crafted examples improve accuracy and consistency.

*Change 3: samples are tagged.* Each headline sits in `<example>` tags, and `<examples>` tags enclose the group, so that Claude can distinguish them from instructions.

*For reviewers.* Please check that the four headlines resemble real digest items, that at least one is an edge case, and that they differ enough to avoid teaching an unintended pattern, such as every headline opening with a place name.

*Follow-up.* Claude can help with this check: the set can be given to it to evaluate for relevance and diversity, or used as the basis for additional examples that it generates.